**Clicked Security posture, landed on Security Center. Where's the off switch?**

*Under Organization settings in claude.ai I chose Security posture, but the heading says Security Center. Wrong page? I'm an Owner and I'm looking for the control that disables it.*

You're in the right place. The menu item is labeled **Security posture** (https://claude.ai/admin-settings/security-center), and the page it opens is headed **Security Center**.

To disable it, open the actions menu at the end of the page's header row and choose **Turn off Security Center**. Check your integrations first: after you turn the page off, the Compliance API's Security posture endpoint returns 404 for your organization, and it keeps doing so until the page is turned on again. Owners, Primary owners, and members whose custom role has **Owner access** can turn it off and on.